**I've been reading about the Claude Compliance API, and I think there's a way to see the personal preferences of an organization's members, but that it's still in beta. Do I have that right?**

Yes on both counts. The Claude Compliance API has an operation called "List organization members' personal preferences", and it is marked as being in beta. The request looks like this:

```
GET /v1/compliance/organizations/{org_uuid}/user_preferences
```

The path segment is `user_preferences`, written with an underscore, and `{org_uuid}` identifies the organization whose members' preferences are listed. It is a separate endpoint from `GET /v1/compliance/organizations/{org_uuid}/users`, which lists the organization's current user members.